Halfway through a large ticket-triage job, a help desk product sees a failure notice after an MCP server goes down. The developer's code marks the whole job dead, yet the job later finishes.

The product uses workflow runs in Claude Managed Agents, a beta feature in which the agent writes a program that runs many agents, each in its own session thread. When something the session depends on fails, such as the model, an MCP server, credentials, or billing, the failing thread's stream gets a `session.error`. That event doesn't end the run by itself.

The run ends with `program_error` only if the failure makes one of its threads fail and the workflow lets that failure end the run. The developer should keep tracking the run until `workflow_run.status_ended` arrives and read the outcome from its `result`.